**Will my replayed thinking blocks be checked?**

A request that returns earlier thinking blocks to Claude may have them compared against the system prompt, tools, and messages that originally came before them. That comparison happens on the Claude API and some cloud platforms when the target is Claude Haiku 5.5, Claude Sonnet 5.5, Claude Sonnet 5.6, Claude Opus 5.5, Claude Opus 5.6, Claude Mythos 5.1, Claude Mythos 5.2, Claude Fable 5.1, or Claude Fable 5.2. The comparison is called the prefix check, and these nine are the models with preserved thinking.